A data analyst is asked how often an automated safety check actually stops a coding agent. If it never fires, it may be doing nothing. If it fires constantly, it will obstruct ordinary work. She looks for a real figure.

Gusto supplies one. Martin Emde's team there analyzed its Claude Code session transcripts under auto mode, the setting in which a classifier evaluates each action and blocks those that look potentially harmful. In the team's own analysis, roughly 10% of session transcripts since mid-May 2026 included an auto mode denial, meaning a blocked action. Anthropic's article of August 7, 2026 presents this as evidence that the classifier is doing real work without dragging on legitimate tasks.

The analyst should note the unit: the figure is a share of session transcripts, not of individual actions, and it comes from Gusto.